The `dpa-review` skill in Anthropic's claude-for-legal repository has a signing gate that addresses users whose configured Role is Non-lawyer. Before a Data Processing Agreement (DPA) is signed or countersigned, the gate's message opens: "Signing a DPA is a legal act — it binds the company to specific data-protection obligations that flow to regulators and data subjects." The message then asks whether the user has reviewed the agreement with an attorney.